# Timeline of a Session in the Zoom RTMS OpenAI Summarization Example

The meeting summarization example in the Zoom plugin's RTMS skill (anthropics/knowledge-work-plugins) collects transcript data through the `@zoom/rtms` SDK and sends it to OpenAI. Its events unfold in this order.

**A webhook arrives.** The handler tests `if (!RTMS_EVENTS.includes(event)) return;`, where `RTMS_EVENTS` holds `"meeting.rtms_started"`, `"webinar.rtms_started"` and `"session.rtms_started"`. A meeting, a webinar or a Video SDK session can therefore start the same flow. The handler creates a client, registers callbacks, starts a timer and joins.

**Transcript segments come in.** Each one is decoded and stored with its speaker and time:

```javascript
client.onTranscriptData((buffer, timestamp, metadata) => {
  const text = buffer.toString('utf8');
  transcripts.push({
    speaker: metadata.userName,
    text: text,
    time: new Date(timestamp)
  });
});
```

**Five minutes pass, and every five minutes after that.** A `setInterval` timer with a delay of `5 * 60 * 1000` ms, saved as `summaryInterval`, fires. If `transcripts` is empty, it returns without calling the API. Otherwise it joins all stored segments into `speaker: text` lines and sends that full transcript to `openai.chat.completions.create` with `model: "gpt-4"`. The system message reads: "Summarize this meeting transcript. Include key points, decisions, and action items."

**The client leaves.** The `onLeave` handler first runs `clearInterval(summaryInterval)`, which ends the periodic summaries. It then rebuilds the full transcript and makes one more `gpt-4` call for a final summary with four parts: key topics discussed, decisions made, action items with owners, and follow-up items.